Guessing whether Acme will launch a new policy type, or naming another insurer's plan, would break the prompt rules of Anthropic's Python insurance chatbot for the Claude API. The prompt tells the assistant "Do not speculate about future product offerings or company plans," and separately, "Do not mention any competitor's products or services." The first instruction is item 3 and the second is item 5 in the numbered list held by the constant `ADDITIONAL_GUARDRAILS`.